**Briefing for a product lead: Linked billing in four questions**

*What would a customer actually do?* With Linked billing, a customer's Claude organization pays for our app's Claude usage. The customer goes through up to four screens on `auth.claude.com`: **Select an organization**, **How it works**, **Set a monthly spend limit**, and a final review of what our app can do, including the cap, which ends with **Link and authorize**. Our app's name is displayed throughout, and every screen offers **Cancel**. After the last click there is no confirmation from Claude; the browser simply returns to us.

*Who stays in control afterward?* The customer does. Picture an Admin at Acme who approves our app with a monthly spend cap of $200 USD. Acme can later adjust that amount, or unlink us entirely, on its Linked platforms page, https://platform.claude.com/keys/linked-platforms.

*What changes in our API calls?* Linked billing is available in beta on the Claude API, its listed platform. A request that sends `billing_policy` must carry the beta header `user-profiles-billing-2026-10-01`. Our remaining requests don't need it.

*How stable is it, and under which terms?* Linked billing belongs to Claude Platform OAuth, which Anthropic provides as a Beta Service, meaning prerelease software. It comes under our agreement with Anthropic, for example the Commercial Terms of Service, and under the Service Specific Terms. Anthropic warns that it might not be suitable for production use and that endpoints, parameters and behavior can change while the beta lasts. The launch plan should reserve engineering time for such changes.